**Q: What is Claude Fable 5 supposed to be for?**

Anthropic's article "Working with Claude Fable 5 in Claude Cowork," published July 16, 2026, described Claude Fable 5 as the company's most capable generally available model at that time. It said the model was built for long-running, complex and asynchronous work. The article opened by saying Claude Fable 5 "can carry long, complex work on its own," and it explained how to use the model in Claude Cowork, Anthropic's agentic AI system for knowledge work, starting with as little as an idea and getting to finished work.